anthropics/claude-code-playground is a GitHub repository of Claude Code setups, skills and demos. Anthropic's DevRel (developer relations) team maintains it and fills it with things the team found useful or fun and wanted to share. The README states plainly that it "is not an official Anthropic product" and calls the collection a playground.